A coding agent built on Claude Opus 5.6 used to take on multihour rewrites. Since the team gave it a 20,000-token allowance per job, it sometimes declines, handles only a sliver of the request, or quits early with partial work. The team is about to start adjusting other request parameters.

The first thing to change is the allowance. It is a task budget (`output_config.task_budget`), a beta Messages API feature enabled by the `task-budgets-2026-03-13` header that shows Claude a token countdown for the whole agentic loop. A budget clearly too small for the work can cause refusal-like behavior: Claude Opus 5.6 might decline the task, scope it down aggressively, or stop early rather than begin work it cannot complete.

When unexpected refusals or premature stops appear after setting `task_budget`, raise `total` before debugging other parameters, and size it against the actual distribution of task lengths.